An escape-room chain's hint-giving agent needs to remember which puzzles stump players. The developer checks whether the chain's model and cloud both allow that.

Claude Managed Agents memory stores, which keep text documents across sessions, are in beta on the Claude API, Amazon Bedrock, Claude Platform on AWS and Claude Models on Google Cloud (Anthropic managed). The last two don't support them for sessions on self-hosted environments.

These models are supported:

- **Fable:** `claude-fable-5-2`, `claude-fable-5-1`, `claude-fable-5`
- **Mythos:** `claude-mythos-5-2`, `claude-mythos-5-1`, `claude-mythos-5`, `claude-mythos-preview`
- **Opus:** `claude-opus-5-6`, `claude-opus-5-5`, `claude-opus-5`, `claude-opus-4-8`, `claude-opus-4-7`, `claude-opus-4-6`, `claude-opus-4-5-20251101`
- **Sonnet:** `claude-sonnet-5-6`, `claude-sonnet-5-5`, `claude-sonnet-5`, `claude-sonnet-4-6`
- **Haiku:** `claude-haiku-5-5`, `claude-haiku-4-5-20251001`

The chain's agent uses `claude-haiku-5-5` on the Claude API, so both checks pass.